**"Move heavy traffic gradually"**

This step in migrating to Claude Opus 5.6 concerns the Claude API and workloads with heavy traffic. Shift such traffic onto `claude-opus-5-6` progressively instead of all at once. The step is the same for every starting model, so it applies equally to traffic now served by Claude Opus 5.5, by an earlier Opus model back to Claude Opus 4.1, or by Claude Sonnet 5, 5.5 or 5.6.